Actionability is one of four 15-point criteria that the claude-md-improver skill (CLAUDE.md Management plugin) scores when it audits a CLAUDE.md file. It asks whether the instructions are executable. The full 15 points need commands that can be copy-pasted, concrete steps and real paths. Mostly actionable content is given 10, a file with some vague instructions is given 5, and content that is vague or theoretical is given 0.